**Look at stored versions before uploading during setup**

An upload is the last resort when a scan blocks your chosen version during Plugins API release pipeline setup. Begin by asking whether a stored version already holds the content; if so, check its scan. Failing that, an unpinned plugin whose served version is not withheld can finish setup on that version, with the new one uploaded afterward as a build. Only otherwise upload now and check the scan. A repeat result with nothing left to change goes to support, not to another upload. Whichever version you move to becomes the version you want served.